Three events can close the HTTP connections held by an Anthropic Python SDK client. Garbage collection of the client is the default and needs no code. If you'd rather choose the moment, a manual call to `.close()` is the second option. The third ties cleanup to the end of a block of code, through the context manager form `with Anthropic() as client:`.

```python
# Manual close
client = Anthropic()
message = client.messages.create(...)
client.close()

# Context manager
with Anthropic() as client:
    message = client.messages.create(...)
```